A fixed group of tools that Anthropic names, describes and gives input schemas, but that your application executes, can be declared in the Claude Messages API with one line:

```json
{ "type": "computer_toolset_20260801" }
```

No `name` belongs on it, because the date in `type` pins the member list; additional members come only under a new dated `type`. You may add `configs`, an entry-level `cache_control`, or `allowed_callers` limited to `["direct"]`. Such an entry is a client toolset, and `browser_toolset_20260801` is the other one.